**Oops, I ran an older EFS setup file before noticing that the dialog offers a different one. My roles have fixed names. Where's help for that?**

Go to the troubleshooting page for customer-owned storage and find the entry titled "Test setup says that Anthropic could not assume the verify role". It covers people who already ran an earlier Enterprise Frontier Safeguards (EFS, in beta) setup file, the kind that creates IAM roles with fixed names like `anthropic-efs-ingest`.

For a new Amazon S3 bucket, the only file to run is the seven-role one from the Claude Console's **Connect storage** dialog. One caution applies: if a fixed-name setup has already passed **Test setup**, leave it alone. Applying a seven-role file in its Terraform folder deletes those roles and cuts off Anthropic's access.